**Comparison: what Notion brought to External Agents and what Claude Managed Agents supplied**

Notion's External Agents feature runs on Claude Managed Agents, the suite of composable APIs that Anthropic offers for building and deploying agents at scale. In a Q&A with Anthropic, Notion product manager Eric Liu explained how the work divided between the two sides.

**Notion's side**

Notion focuses on what is native to its product, which Liu identified as company knowledge. Its own agent, he said, is good at using Notion but is not the best at coding. Notion also had the demand: users were asking for Claude directly in Notion and did not want to go through one agent to reach another.

**The Claude Managed Agents side**

- *Coding strength.* Liu said Claude models are very good at coding, the area where Notion's agent is not the best.
- *Integration.* In his words, "we just pulled in the API and it worked within the product."
- *Infrastructure.* He called a layer that can do long-running tasks "really essential." Continuing to run tasks, managing memory and producing high-quality outputs over time form a layer that he considers critical on top of the model itself.
- *Setup.* The best surprise, according to Liu, was that Notion did not have to set up any of this. The skills and packages it needed were very easy to spin up.
- *Code execution.* He described the sandbox as really important for coding use cases and the GitHub endpoint in Managed Agents as really useful.

**Where the two meet**

Part of Notion's user flow is the ability to connect GitHub. Through that connection, users can pull in their repos and then run the code.